Renée added a `/focus` command to her game studio's Claude Code mod, and the asset lookup tool that worked yesterday disappeared. Both are registered in the same `session.start` hook, with the command first.

The cause is a name collision. `$.command.register` throws when the name belongs to a built-in command, with a message such as `"/focus" refused: it is the built-in /focus`. Claude Code skips a hook that throws, so the rest of her `session.start` hook, including the tool registration, never ran.

She should type `/` in a session to see the built-in commands and pick an unused name. To protect the rest of the hook, she can register commands last or wrap the call in `try` and `catch`:

```javascript
on('session.start', async ($, e, next) => {
  try {
    await $.command.register({ name: 'sprintfocus', description: 'Show the sprint goal' })
  } catch (err) {
    // A taken name no longer stops this hook
  }
  return next(e)
})
```